Deciding how to hand off work from a live Claude Code session comes down to whether you want to stay in it. If you want your terminal back while the conversation carries on without you, use `/background`. If you want to keep typing in the original while a duplicate takes on work in the background, use `/fork`. Either way, the resulting background session is listed in agent view, the research preview screen that `claude agents` opens.